Fleet managers using a delivery-van dashboard want fuel logs analyzed and plotted. The developer copied the JSON used for PDF attachments, changed the type name, and is unsure whether the nested part still belongs.

In the Claude Messages API, the block that hands a Files API upload to the code execution tool is `container_upload`. It serves datasets and other files of varying MIME type, for data analysis and visualization. Its shape is flatter than that of `document` and `image` blocks, which wrap the ID inside a `source` object. This block has two fields and no wrapper:

```json
{
  "type": "container_upload",
  "file_id": "file_011CNha8iCJcU1wXNR6q4V8w"
}
```

Fill `file_id` with the `id` returned when the fuel log was uploaded. Referencing a file this way works on models that support the given file type.